**Host overlap in Claude Tag's Connect a Google Cloud identity dialog**

The **Connect a Google Cloud identity** dialog in Claude Tag won't connect while another Google Cloud connection in the chosen bundle already lists the same host under **Allowed hosts**, whatever that connection's provider or service account. Claude uses the first connection in a bundle whose hosts match a request, so the new one would never serve the shared host. Remove that host from the new connection's **Allowed Google hosts**, choose another bundle, or first narrow the existing connection's **Allowed hosts** in its **Edit connection** dialog.